A site reliability engineer named Yusuf finds out that his organization's outside storage has a problem only when a colleague complains. He has a scheduled check in mind, but he would prefer to be notified both when the storage breaks and when it comes back.

Webhook events, which are notifications sent to an endpoint that he runs, fit this job. Version 1.13.0 (2026-11-23) of the Anthropic TypeScript SDK added webhook events for external storage failure and for external storage recovery. With 1.13.0 or later, his handler can open an alert on the failure event and close it on the recovery event.

The same release added External Storage to the Admin API beta. Any script that Yusuf writes to work with External Storage on that basis relies on a beta part of the Admin API.